**Q: My app calls Opus 4.8 with the fast speed setting, and I probably won't get around to touching it before December. I figure those calls will just quietly drop back to normal speed once the feature's gone, so no rush?**

No, they will fail. According to Anthropic's changelog entry of October 30, 2026, fast mode for Claude Opus 4.8 ends on November 30, 2026, and after that date any request to `claude-opus-4-8` that includes `speed: "fast"` returns an error. An app that keeps sending that model and setting together will start failing unless it changes. If you want to stay on fast mode, switch the model to `claude-opus-5-5` (Opus 5.5) and keep `speed: "fast"` unchanged.